**Troubleshooting Claude Code plugins: `Marketplace '<name>' is seed-managed`**

**Symptom.** A plugin marketplace is a catalog that Claude Code installs plugins from. You tried to update one by name from your shell:

```shell
claude plugin marketplace update <name>
```

The command failed with the line below, followed by a hint to ask your admin:

```text
Marketplace '<name>' is seed-managed (<dir>)
```

In the real message, `<name>` is replaced by the name of the marketplace and `<dir>` by a directory.

**Cause.** The marketplace was in place before you ran the command. An operator pre-populated it through `CLAUDE_CODE_PLUGIN_SEED_DIR`, and a marketplace supplied that way is called seed-managed. Claude Code handles such a marketplace as read-only, so it refuses an update aimed at it.

**Fix.** Contact the person who maintains the seed image, tell them what needs to change in the marketplace, and ask them to update the image. That person is the route for changing the content of a seed-managed marketplace.

**A similar refusal with a different cause.** If the update was instead refused with `Marketplace source '<source>' is blocked by enterprise policy`, seeding isn't the reason. That message means an administrator set `blockedMarketplaces` or `strictKnownMarketplaces` in managed settings and the source isn't permitted. The remedy there is to ask the administrator to allow the source, or to add one of the allowed sources that the message lists.